**My Claude Sonnet 5.6 stream goes quiet, then the thinking text shows up. Is this a bug?**

*I'm new to streaming with the Claude API. I set `display: "summarized"`, and nothing readable arrives for a while.*

That is the expected pattern on Claude Sonnet 5.6 and Claude Opus 5.6. With `display: "summarized"`, which returns a summary of Claude's reasoning, these models give you a stretch with no text while Claude thinks. Afterward the summary comes through in `thinking_delta` events, the stream events that carry a thinking block's text:

```sse
event: content_block_delta
data: {"type":"content_block_delta","index":0,"delta":{"type":"thinking_delta","thinking":"Compare both orders, then add tax."}}
```

Only the summary is held back. Everything else in the response streams normally, including progress updates, which arrive in thinking blocks of their own.